**`cilium` as the AKS engine for `closed` and `gateway` egress**

`cilium` is the only AKS network policy engine under which self-hosted Claude Managed Agents can use the `closed` and `gateway` egress modes. Two more conditions apply. The extra setup described in the release archive's documentation must be done, and LocalDNS must be off in every pool that can run sandboxes or the egress gateway. LocalDNS is a per-node DNS proxy that AKS might enable automatically, and in these two modes a sandbox that can reach it doesn't start. Clusters on `calico` or `azure` stay on `egress.mode: publicInternet`.